**`write_to_file` for documents made by Agent Skills**

`write_to_file` is the method that stores downloaded Files API content on disk in the Anthropic Python SDK. It is called on the object that `client.files.download` returns. For a file produced by an Agent Skill, the filename passed to it can be read from `client.files.retrieve_metadata`. Here `file_id` is an ID taken from the Claude Messages API response that ran the Skill:

```python
client = anthropic.Anthropic()
file_metadata = client.files.retrieve_metadata(file_id=file_id)
file_content = client.files.download(file_id=file_id)
file_content.write_to_file(file_metadata.filename)
```